**What to show a user when resuming a Claude reply fails**

Sometimes recovery does not succeed. Too little text may have arrived to resume from, or the second Messages API stream may stop short too. The user then has no complete answer, and the app can respond by offering to send the original question to Claude again. A refusal adds one duty, which is to remove the streamed text from view. Resuming from saved text is available only for text replies on Claude 4.6 and later models.